# Worked example: limiting Claude Tag to a pilot group

A company on the Claude Enterprise plan wants to try Claude Tag, the beta feature for tagging @Claude into Slack conversations, with one team before opening it more widely.

**Who does the setup.** Priya holds the Admin role and volunteers, but that role can't set up Claude Tag's access and channels. Only a Primary Owner or Owner can, so Marcus, an Owner, takes the job. With the Claude app already installed, he provisions Claude's identity, connects the company's tools and repositories, and picks the channels where Claude Tag can work.

**Choosing a mode.** Marcus opens **Organization settings > Claude Tag** and looks at Member Access, the setting that decides who can use Claude Tag. It can be open to anyone in the Slack workspace, open to any member of the Claude organization, or restricted to members whose role allows it. The first two modes are wider than the pilot group, so he needs the third.

**Applying it.** Restricting by role takes two actions:

1. Set Member Access to "Only members whose role allows it".
2. Grant the "Claude Tag in Slack" capability to a custom role, in this case the one held by the pilot team.

**Result.** Member Access applies to both channel mentions and direct messages, so the restriction covers both ways of reaching Claude. Pilot members need no individual setup once their channel is ready.

**Plan caveat.** Claude Tag is offered on Team and Enterprise plans, but role-based access is available on the Claude Enterprise plan. A Team plan organization would choose between the other two modes.